**Glossary of Agent Skills terms**

These entries describe Agent Skills as they work on supported models, for example claude-fable-5-2 and claude-haiku-5-5.

**Agent Skill.** A reusable, filesystem-based resource that gives Claude domain-specific expertise in the form of workflows, context and best practices. It turns a general-purpose agent into a specialist.

**VM environment.** The virtual machine, with filesystem access, in which Claude operates. It lets Skills provide capabilities beyond what prompts alone allow.

**Skill directory.** The form that a Skill takes on that filesystem: a folder of instructions, executable code and reference materials, arranged like an onboarding guide for a new team member.

**Progressive disclosure.** Loading information in stages, as it is needed, instead of spending context upfront. The filesystem-based architecture makes it possible. A Skill can hold three types of content, and each type loads at a different time.

**Frontmatter.** A YAML block enclosed by `---` lines that supplies a Skill's discovery information, `name` and `description`:

```yaml
---
name: pdf-processing
description: Extract text and tables from PDF files, fill forms, merge documents. Use when working with PDF files or when the user mentions PDFs, forms, or document extraction.
---
```

**Level 1 (metadata).** The first stage of progressive disclosure, consisting of the frontmatter's `name` and `description`. Claude always loads it at startup and places it in the system prompt.

**Untriggered Skill.** An installed Skill that no request has yet called for. Only its name and description occupy context, so a developer can install many Skills without a context penalty.